"No reply found by search" is the wording the supplier-quote-request skill, in the Claude for Manufacturing plugin, prescribes when an inbox search for a supplier's reply turns up nothing. With M365 connected, the inbox may be searched read-only for the event reference, but nothing is inferred from a miss. Going quiet never moves a supplier to `declined`, the status for a written refusal to bid. Days past due are computed in code from today's date and the due date, and the result goes in the figures block.